**The `anthropic-beta: ce-plugins-2026-09-01` header on Delete Plugin**

`anthropic-beta: ce-plugins-2026-09-01` is a request header that the Delete Plugin endpoint (`DELETE /v1/organizations/plugins/{plugin_id}`) accepts but does not require. Leaving it out brings one obligation: the request must then send the `anthropic-version` header, for example:

```bash
-H 'anthropic-version: 2026-10-21'
```

Delete Plugin belongs to the Plugins API, which is available to Claude Enterprise organizations only.